Stable is the status of Claude's multilingual support on each platform where it is listed: the Claude API, Amazon Bedrock, Amazon Bedrock (bedrock-runtime), Claude Platform on AWS, Claude Models on Google Cloud (Anthropic managed), Claude Models on Google Cloud (Google managed) and Microsoft Foundry. The capability is available on every Claude model. Performance is particularly strong on zero-shot tasks across languages, meaning tasks given without examples in the prompt.